**`$.ui.backdrop` was removed in v2.1.319**

`$.ui.backdrop` was the mod call for backdrops until Claude Code v2.1.319 removed it. Its replacements are `$.theme.set` and `$.theme.clear`. A mod changes `$.ui.backdrop({ id: 'your-backdrop' })` to a `$.theme.set` call and changes `$.ui.backdrop(undefined)` to `$.theme.clear()`, which removes any mod's backdrop. Backdrops show in the Desktop app's Code tab. A replacement call in the form for v2.1.323 or later:

```javascript
await $.theme.set({ backdrop: { scene: 'night-sky' }, overrideColorScheme: 'dark' })
```